Six top-level fields make the smallest valid manifest for an MCPB bundle (a local stdio MCP server plus its runtime) under schema v0.4:

```json
{
  "manifest_version": "0.4",
  "name": "hello",
  "version": "0.1.0",
  "description": "Minimal MCPB server.",
  "author": { "name": "Your Name" },
  "server": {
    "type": "node",
    "entry_point": "server/index.js",
    "mcp_config": {
      "command": "node",
      "args": ["${__dirname}/server/index.js"]
    }
  }
}
```

The schema version goes in `manifest_version`, while the package's own semver goes in `version`. A unique lowercase, hyphenated identifier belongs in `name`, and the marketplace's one-line summary in `description`. An `author` may add `email` and `url` to its `name`. Entry point and launch settings live in `server`.